**The Connectors directory as the way to add another service**

The Connectors directory in claude.ai, at https://claude.ai/customize/connectors, is where a person finds a connector for a service and connects it to Claude. A connector is an integration that links Claude to an outside service. Google Calendar is one entry there. To use a different service with Claude, the person looks in the directory for that service's own connector and connects it.